`DELETE /v1/organizations/users/{user_id}` covers one of two offboarding cases in a Claude Enterprise organization: the person who already joined. The `id` for the path comes from an email lookup, the Admin API key needs `write:members`, and the member's seat, if they held one, goes back to the pool. Members who hold administrative roles cannot be removed through the API. The endpoint has no part in the other case. Someone who was invited and never joined produces no member in the lookup, so the step is to list invites and withdraw their `pending` invite.